Exporting data, deleting an account, and deleting or renaming a single conversation are distinct tasks for a Claude Free, Pro or Max user, and each one has its own guidance from Anthropic. A further article answers whether data sent via Claude can be deleted. All of this guidance sits at privacy.claude.com, in the Anthropic Privacy Center's Consumers collection.